A new hire at a freight-quoting company is told to write the team's rule for naming models in config files. One colleague says to use an "alias," another says to use a "pinned snapshot," and the new hire cannot tell how either term relates to the string `claude-sonnet-5` already in the repository. Her draft rule is currently a list of question marks.

Claude Platform explains all three ideas on its Model IDs and versioning page, https://platform.claude.com/docs/en/about-claude/models/model-ids-and-versions, which covers how model IDs, aliases, and pinned snapshots work. Reading it first lets her base the rule on Anthropic's definitions. A model ID is the string that identifies a model on a platform, and it can vary between platforms: Claude Sonnet 5 is `claude-sonnet-5` on the Claude API, `anthropic.claude-sonnet-5` on Amazon Bedrock, and `global.anthropic.claude-sonnet-5` on Amazon Bedrock (bedrock-runtime).